**Decision guide: the Anthropic TypeScript SDK on Amazon Bedrock, Vertex or Foundry**

A TypeScript team that reaches Claude through a cloud platform can compare its requirements with the releases of anthropic-sdk-typescript that introduced each capability.

**If the platform is Amazon Bedrock**
- To bypass local auth requirements, use `skipAuth` on the Bedrock client, which version 0.51.0 added on 2025-05-15.
- For an edge runtime, version 0.57.0 (2025-07-21) brought better edge runtime support.
- To authenticate with an API key, look to 0.82.0 (2026-04-01), which added API key support in the Bedrock SDK.
- For Bedrock Mantle, the client was created in 0.85.0 (2026-04-07).

**If the platform is Vertex**
- More flexible authentication came with AuthClient interface support in 0.56.0 (2025-07-03).
- The global endpoint gained support in 0.58.0 (2025-08-05).
- The US multi-region endpoint gained support later, in 0.83.0 (2026-04-03).

**If the platform is Foundry**
- The repository added a Foundry SDK in version 0.70.0, released on 2025-11-18.

**If the need concerns the client itself**
- The `withOptions` helper arrived in 0.50.0 (2025-05-09).
- Endpoint-specific base URLs arrived in 0.55.0 (2025-06-24).

When several requirements apply, the newest release among them sets the minimum. A Vertex application that needs AuthClient support and the global endpoint has 0.58.0 as its floor, and moving it to the US multi-region endpoint raises the floor to 0.83.0. A Bedrock application that combines `skipAuth` with API key support elsewhere in its code needs 0.82.0, because the API key release is the later of the two.